**Could a trial attestation affect our real Security posture results?**

*We want to demo the unlisted-editor alert to the team, but I'm nervous about side effects.*

It can. Until the test attestation is cleared, it can change that control's result. Choose a control that has no attestation and whose result no one relies on.

For the test itself, pick a person who can attest but who is not on your SIEM's allowlist of attestation managers. Have them attest to that control and then clear the attestation. For a live demo, allow for delay: both `org_security_control_attestation_updated` activities can take a while to reach the Compliance API Activity Feed, so the alert may not appear right away.